Adspirer Retail Media Ads, the Claude marketplace plugin for Amazon Ads and Walmart Connect campaigns, leaves two jobs with the user: setting the strategy and approving the moves. New campaigns start in a paused state. The plugin's listing gives the consequence directly: "new campaigns start paused, so nothing goes live without you."